**Troubleshooting: seat numbers look wrong on a Claude Team or Enterprise plan**

**Seats are taken, but the people I invited haven't joined.**
An invitation holds a seat from the moment it is pending. Acceptance is not required for the seat to count as occupied. Invitations expire after 21 days, and anyone who missed that window needs a new one.

**The seat type I want isn't in the list.**
When you add a member, the seat type selector offers only types that your plan already owns.

**I'm being asked to buy a seat while adding someone.**
This prompt appears when all seats of the type you selected are already assigned.

**I removed a member, but the plan's seat total stayed the same.**
That is the expected behavior. Removal ends the person's access immediately and frees their seat for someone else, but it does not automatically lower the total seat count of the plan. If the same person comes back and you re-add them under the same email address, their account history is maintained.

**I can't tell who holds which seat.**
Admins and above can click "Export CSV" at the top of the Members section in organization settings. The downloaded file lists current members with details such as name, email address, role and seat type, which makes it useful for reconciling seat usage, auditing membership or keeping a record outside Claude.

**I can manage members, but I can't open Billing.**
Check your role. An Organization Admin can work in Organization settings > Members, but Organization settings > Billing is restricted to Owners and Primary Owners.